A new hire at a parking-meter software company is asked to feed daily Claude Code activity into the engineering wiki. He has read that some accounts are shut out of administrative access and wonders whether he must register something new. A colleague points out that the company already has a Claude Console organization.

That settles it. A company with a Claude Console organization can use the Admin API with that organization, and the Claude Code Analytics API endpoints are part of the Admin API. The exclusions he read about concern organizations on the claude.ai Team plan and individual Console accounts that haven't set up an organization.

He can authenticate with a Console Admin API key and call `/v1/organizations/usage_report/claude_code` with a `starting_at` date. The records returned cover only usage authenticated against the company's Claude Console organization.